# How to write a prompt for a Claude Code cloud session

A Claude Code cloud session runs on cloud infrastructure instead of your own machine. You choose a GitHub repository, describe the task, and can leave while Claude works; when it finishes, Claude opens a pull request for your review. Because you aren't supervising the run, the prompt has to carry the direction you would otherwise give along the way.

**1. Replace vague verbs with success criteria.** Words like "improve" or "fix" name a wish without saying when it has been met. State the observable result. A rate-limiting request, for instance, can say that each API key gets 100 requests per minute, that exceeding the limit returns a 429 status, and that limits reset after 60 seconds.

**2. Say what changes and what stays the same.** List the code or behavior Claude is meant to alter, then list what it should leave as it is.

**3. Draw clear boundaries around the task.** Scope the work so that Claude can finish without needing your guidance partway through. Naming the files involved and the intended end structure helps.

A prompt that applies all three steps:

```
Split the UserService class in /src/services/user.go into three services:
  - UserAuthService (login/logout/sessions)
  - UserProfileService (profile CRUD operations)
  - UserPreferencesService (settings/preferences)

Keep the existing behavior of each operation unchanged.
Do not modify the database schema.
The task is complete when the three services exist and all tests still pass.
```

The three named services set the scope, the two middle lines mark what is off limits, and the last line defines completion.